A recruiter scrolls through a table of several hundred candidates each morning and copies phone numbers by hand into her phone app. The developer building her internal tool wants each row to have a button that starts the call, and wants the row to show whether the call is ringing, connected or finished.

Among the Zoom Phone scenarios in the Zoom plugin for Claude (partner-built, in Anthropic's knowledge-work-plugins repository), the click-to-call from a lead table pattern fits. The call is started from the contact row in one of two ways: with `zp-make-call`, or with a URI scheme launch. To keep the interface current, the tool subscribes to call status events and updates the display as they arrive. Starting the call and reflecting its state are two separate pieces of the pattern, and the developer needs both for the button and the status indicator.